# Lecture notes: the limits of a development stack

Self-hosted Claude Managed Agents offers a useful example of one release with two deployment paths.

**1. What the Compose path contains.** Docker Compose brings up three kinds of component on a single machine: the server, a PostgreSQL database for it, and workers that give every session its own sandbox container. With these running, a developer can talk to an agent from the terminal, verify that tool calls executed in a sandbox container, and view the session in the console on that server.

**2. What it is for.** Development only. The stack serves plain HTTP and is not meant for production. Anthropic's recommendation for production is the release's two Helm charts, deployed on Kubernetes.

**3. Where its boundaries are.** Two points matter.

- *Network.* Port 8400 is published by default only on the Docker host's loopback address, `127.0.0.1`. Under some Docker Engine releases before 28.3.3, machines on the host's local network can reach the port too, so the loopback default is not a guarantee on those releases.
- *Host.* Agent tools run in containers on that same machine. The machine should therefore hold nothing you need to protect.

**4. How it grows.** Trying the console changes how Compose is invoked. From the console setup onward, `docker compose` commands run with two files named in `COMPOSE_FILE`. A shell that forgets variables between commands needs the assignment in front of every command:

```bash
COMPOSE_FILE=docker-compose.yml:docker-compose.oidc.yml docker compose logs -f cma-server
```